**Pull request review: "Sanitize model calls at our proxy" for self-hosted Claude Managed Agents**

The change concerns a proxy named by `ANTHROPIC_BASE_URL`, with the Claude API as the server's inference provider. It removes the `User-Agent` header and rejects request bodies with fields outside an allowlist that lacks `metadata.user_id`.

**Comment 1, blocking.** The server includes this in the body of its Claude API calls by default:

```json
{"metadata": {"user_id": "cma-server"}}
```

A proxy on this path must accept `metadata.user_id`. If it rejects the field, every model call fails. The same requirement holds for calls to Microsoft Foundry and to gateways that accept Claude API requests. Calls to Amazon Bedrock, to Claude Models on Google Cloud (Google managed), and to gateways with another request format never carry it.

**Comment 2.** The description says that dropping `User-Agent` keeps Anthropic from counting self-hosted usage. It doesn't, because Anthropic can count with the `cma-server` label on any call that reaches it.

**Comment 3.** The description also says that `User-Agent` identifies our deployment. The header gives the server software's name and version on each model call and model-listing request, and the label is the same on every server. Neither identifies us by itself. On Claude API calls, the server's credential identifies our organization.

**Comment 4.** Expect up to three more headers at this proxy: `anthropic-managed-agents-session-id`, `anthropic-managed-agents-agent-id`, and `anthropic-managed-agents-environment-id`. They hold server-generated IDs that let Anthropic attribute usage and that encode their creation time, with no name or content. No server setting turns them off. They are absent from the server's credential checks and from calls under other providers.